**Q: How do I stop the desktop app compacting my Claude Code chat while I'm away? Session runs in WSL.**

Set `idleCompaction` to `false`. Idle compaction is the Claude Code feature that swaps a long conversation for a summary after you step away, and this key switches it off for sessions in the desktop app and the VS Code extension's chat panel.

```json
{
  "idleCompaction": false
}
```

Put it in `~/.claude/settings.json` on the machine or WSL distribution where the session actually runs. In your case that means the file inside the WSL distribution. Another Claude Code settings file also works, such as the project's `.claude/settings.json` or `.claude/settings.local.json`. The key requires Claude Code v2.1.290 or later, and earlier versions ignore it.